The `'debug'` log level makes the Anthropic TypeScript SDK log its HTTP requests and responses, including headers and most bodies. Three kinds of body are left out. File uploads and downloads are one, and error responses that the SDK retries are another. The third is streamed responses, although an event that the SDK can't parse is logged. Enable the level with `new Anthropic({ logLevel: "debug" })`.